**Checklist item for our first Claude Managed Agents build: "enable prompt caching." What do I set, and how do I confirm it's working?**

You can cross that item off. In Managed Agents, prompt caching is always on, so no opt-in step exists. That differs from the Messages API, where a request uses caching only if you add `cache_control`. By default, a Managed Agents cache entry has a 5-minute lifetime. To confirm activity, look at the session's usage, where cache reads and cache writes both show up. Prompt caching on Managed Agents has Beta status and covers all models. It is offered on the Claude API, Claude Platform on AWS, and Claude Models on Google Cloud (Anthropic managed).